**Does Rubrik Code Guardian run its scans against our live repos?**

It does not, according to the Claude Marketplace listing for this Claude-powered code security service. The secure scanning feature of Rubrik Code Guardian runs reviews from an air-gapped copy of the code, inside an isolated environment. That environment is removed when the run ends. Because the review works on the copy, the listing says, your live repositories stay untouched. The repositories that the listing names for review are those on GitHub or Azure DevOps.